An account executive at a payroll software firm asks Claude about a buyer she is meeting tomorrow. The write-up has his title, his scores and his recent activity, but no heading for website visits. She wonders whether something broke.

The gap is intended. She is using the contact-research skill from the partner-built Common Room plugin in the anthropics/knowledge-work-plugins repository, which connects Claude to Common Room's MCP server. The skill's rule for the contact profile is: "Include only sections data was returned for; omit the rest." When Common Room returns no visit data for a person, Claude is told to drop the Website Visits heading instead of printing it empty. Scores, Recent Activity, Spark Profile and Segments work the same way. This fits the plugin's stated aim that every output is grounded in real Common Room signal data.